**How to sequence cost work on a tool-using Claude API agent**

This order follows Anthropic's measurements of an issue-triage agent on Claude Sonnet 5, in a 20-issue version and a long version. Each cost is a mean of three runs, taken from the responses' usage fields at that model's list prices, with cache writes at $2.50 USD and cache reads at $0.20 USD per million tokens. Cache prices differ by model, so reprice for yours.

1. **Turn on prompt caching.** The 20-issue job cost $3.36 USD a run without it and $0.57 USD with it.
2. **Trim the input.** Input trimming here means image resizing and tool search. It removed a further 26% from that $0.57 USD, and 21% from the long job's $1.38 USD. Caching plus trimming came to 88% below the uncached 20-issue run.
3. **Record the new baseline.** With both on, the runs cost $0.42 USD (20 issues) and $1.09 USD (long).
4. **Add a single context lever and compare.** Anthropic's comparison of August 19, 2026 tried context editing, compaction and a prune separately, and treated any change below 10% as none.
5. **Keep only what pays at your run length.** On the long job, the prune saved 39% and compaction 32%, while context editing's 4% rise counted as no change.

**Warning for short runs.** Context editing can increase the bill. On the 20-issue job it was set to clear at least 2,000 tokens after the prompt passed 20,000, keeping the three most recent tool uses, and the run cost 73% more than the $0.42 USD baseline.